Claude Opus 5.6 behaves differently from Claude Opus 5.5 in ways that justify a prompt review. Its writing is more concise, it can read more on research tasks, and it can begin calling tools before stating a plan. The time estimates it gives usually assume that the model itself performs the work. When people will do the work, the prompt should state that.